**Q: How do the sample skills in Anthropic's create-cowork-plugin templates say when they ought to be used? I'm staring at a blank `SKILL.md` and don't know what goes on top.**

In those templates, from the knowledge-work-plugins repository, each `SKILL.md` opens with YAML frontmatter, a metadata block between `---` lines. It holds a `name` and a `description`. The description says when to use the skill and quotes trigger phrases that a user might say, such as "summarize this meeting", "review my changes" or "fix lint errors". The `fix-lint` sample begins like this:

```markdown
---
name: fix-lint
description: >
  Auto-fix linting issues in changed files. Use when the user asks to
  "fix lint errors", "clean up linting", or "auto-fix my lint issues".
---
```

Below the frontmatter comes the Markdown body, which holds the skill's instructions or its reference knowledge.